The Claude marketplace listing for "Omnichannel Customer Support - Chatway", a plugin for managing customer support in Claude with Chatway, ends with a statement about compatibility: "Works with Shopify, WordPress, Wix, and any website." Three platforms are named individually in that sentence, and the final phrase extends the listing's claim to websites in general.